A pet adoption platform's engineer pasted a cleanup command from a colleague's notes, and afterward a Secret holding the team's own certificate was still sitting in the cluster. When deleting the credentials of a Helm install of an MCP tunnel in Claude Enterprise, the delete command has to name what this install really has. Start by listing:

```bash
kubectl -n mcp-tunnel get secrets
```

Identify `mcp-tunnel` and every Secret created for a token, a CA or a certificate. Edit the delete command to include each one, then verify:

```bash
kubectl -n mcp-tunnel delete secret mcp-tunnel tunnel-connect
kubectl -n mcp-tunnel get pods,secrets
```

Here the engineer would add `tunnel-tls`. The final listing should contain nothing from this install. One exception applies on Argo CD, where renewal pods may stay.